Reply.io MCP for Claude, the marketplace plugin that connects a Reply.io account to Claude, lists tools for approving messages and tools for knowledge bases, offers and playbooks. In the set shown below, the first two names are the message approval tools, and the remaining four concern knowledge bases, offers and playbooks.

```
reply_approve_message
reply_bulk_approve_messages
reply_add_knowledge_base_source
reply_attach_knowledge_base_to_sequence
reply_attach_offer_to_sequence
reply_attach_playbook_to_sequence
```